**Pre-launch checklist for a merchant agent built on Claude for commerce**

A regional ticket seller is about to release a merchant agent, the Claude for commerce agent that supports the people running a store. Claude for commerce is an open-source reference implementation, not a hosted service, so these checks belong to the team that forked it.

**1. Runtime and platform agree.** The seller reaches Claude through Amazon Bedrock, so it should be on the Messages API or Claude Agent SDK runtime. Those two can target the Claude API, Amazon Bedrock, Claude Models on Google Cloud (Google managed), Microsoft Foundry, or the team's own gateway. The Claude Managed Agents path runs on the Claude API, so choosing it would mean using that platform.

**2. The model ID has the right format.** Compare the configured value with the repository's deployment guide, which shows the format each runtime path expects and where each path picks its platform.

**3. Absent systems are switched off.** The merchant agent's backend interface covers analytics, catalog, inventory, pricing, and campaign systems. This seller has no campaign system. Turning it off through the configuration flags removes its tools and its prompt lines from the agent.

**4. The backend implementation has been read against the guide.** The repository's backend guide walks through four topics: identity and credentials, ordered flows, checkout hand-off, and products with options. Review each one that applies to the interface you implemented.

**5. An eval suite gates continuous integration (CI).** If none exists, run this command from the blueprint's Claude Code plugin:

```
/author-commerce-evals
```

It builds three things: a runner, a first set of cases based on the seller's own catalog, and a replay gate for CI.